**If I register one webhook endpoint for Managed Agents, will it get flooded with every event in my workspace? I only care about broken vault credentials.**

No. Subscriptions are per event type, and the type is the value of `data.type` in the payload. A Managed Agents webhook endpoint receives only the types that it is subscribed to.

For your purpose, subscribe the endpoint to `vault_credential.refresh_failed` in the Console under Manage -> Webhooks and leave the other types unselected. An event such as `session.status_idled` will then not be delivered to it. The same rule applies if your needs grow later: adding a branch for a new `data.type` in your handler does nothing until the endpoint is also subscribed to that type.